Git requests need five times the default read timeout at the TLS front end of a self-hosted Claude Managed Agents server: 10 minutes against a default of 2 minutes. The same load balancer or ingress has to accept request bodies as large as 32 MiB, and teams that use the Files API raise the upload limits further. To give Git traffic its longer timeout on Kubernetes, attach the rule to paths matching `^/cma-[a-z]+/git/`.